**The transparency log is cryptographically signed, so it counts as a certified control, right?**

*I was planning to list the Access Transparency transparency log from the Claude Compliance API as satisfying a requirement in our audit, on the assumption that Anthropic certified it.*

That assumption is mistaken. Anthropic provides the transparency log, which is in beta, for your information. It was neither designed nor certified to meet any security, privacy, or regulatory requirement. The signatures and proofs let you detect whether committed Access Transparency events were later removed or changed, but they are not a certification. Deciding whether the log fits your obligations is your responsibility as the customer.